**I do agency work, and one of my clients has a very particular voice. Every time I draft a proposal with Claude I have to explain the brand all over again, dig up what we sent last time, and so on. How do I make that stick?**

Set up a Claude project as an account hub for that client. A project is a workspace with its own uploaded knowledge and its own instructions. Put the client's brand guidelines, past deliverables and communication history into the project's knowledge base, so everything lives in one place. Then write project instructions, which apply to every conversation in the project, telling Claude to match the client's tone and to reference their specific context when it creates proposals or reports.